# Design note: a rate-limit dashboard organized by group

**Goal.** Show engineers the limits configured for our organization, using the Claude API endpoint `GET /v1/organizations/rate_limits` from the beta organization API.

**One row per group.** The endpoint organizes limits by rate-limit group, and our rows follow it. A group may be a model family, or it may be an API-surface category such as the web search tool or the Message Batches API. Each returned entry matches exactly one group and brings the limiter values for that group.

**One tab per group type.** The optional `group_type` query parameter filters entries by type. It has six accepted values, so the dashboard has six tabs: `"batch"`, `"files"`, `"model_group"`, `"skills"`, `"token_count"` and `"web_search"`. The web search tab, for instance, requests `/v1/organizations/rate_limits?group_type=web_search`.

**Parsing `group`.** In a `BetaOrganizationRateLimit` entry, `group` identifies which group the limits cover. The parser has to accept any of six objects: `BetaOrganizationRateLimitBatchGroup`, `BetaOrganizationRateLimitFilesGroup`, `BetaOrganizationRateLimitModelGroup`, `BetaOrganizationRateLimitSkillsGroup`, `BetaOrganizationRateLimitTokenCountGroup` and `BetaOrganizationRateLimitWebSearchGroup`.

**The models column.** Only the `"model_group"` tab displays model names, because `models` is `null` for every other `group.type`. The column shows aliases alongside full names, as the field includes both. We read the names from each response and do not hard-code them: the field is limited to models the organization has access to, and another organization running the same dashboard can see a different set.